A platform architect oversees a system split into a great many separate services. A colleague has proposed an AI coding tool, and she doubts that such a thing has been used anywhere as sprawling as her own environment. She asks for an example at that scale.

Anthropic offers one in its article "Fix software bugs faster with Claude," published October 28, 2025. The featured customer is Ramp, which the article says uses Claude Code to accelerate delivery across hundreds of services. Claude Code is Anthropic's command line tool for agentic coding, and the article describes it as built for autonomous debugging across large codebases, including multi-file investigations.

The example speaks to her question because of its breadth: hundreds of services at one company. The article presents it under the heading "Real results: Ramp's faster incident resolution."